An engineer volunteering for the Model Context Protocol (MCP) project wants to speed up repository creation. His plan is a brand-new tool on his laptop, plus a few settings clicked through by hand and remembered only by him.

The charter of the MCP Infrastructure Working Group, which builds MCP's shared infrastructure and automation, points him toward a different design. It says the group should build on existing repositories and tools, so he should look at what the project already has before starting fresh. It says shared workflows should make resources easy to create, manage and remove, so his automation should handle more than the moment of creation. It also says configuration and changes should be recorded so they can be reviewed and reproduced, which means the settings in his head need to be written down where others can check and repeat them.